Someone who wants to analyze apps, keywords, competitors or markets from within Claude, using AppTweak data as the basis, can look in the plugin marketplace on claude.com. The listing there that serves this purpose is the AppTweak plugin, described as a way to "Ask questions and analyze apps, keywords, competitors, and markets using AppTweak data."